An incoming clinic student will not find full documents or the complete contact record inside a handoff memo. Each document appears as a pointer giving its date, type, path or file reference, and a status of filed, drafted or in review queue. Client contact is condensed to three lines, and the student reads the whole log at:

```
~/.claude/plugins/config/claude-for-legal/legal-clinic/client-comms/[case-id]/log.md
```

These rules come from the memo template of the `/semester-handoff` skill in Anthropic's legal-clinic plugin.